Someone using Claude who needs premium media for a project, whether images, videos, music or sound effects, can find an option in the Claude Marketplace on claude.com. One plugin there says in its listing that users can search for and download all four kinds of content for any project. That plugin is Shutterstock, and its page offers an "Add to Claude" link for adding it to Claude.